**Q: My Claude Code chat panel in VS Code doesn't look like the one my teammate got when she installed it fresh this week. Is mine broken, or is there a way to match hers?**

A setting controls the design. As of v2.1.339, first-time installs of the Claude Code extension in desktop VS Code get a default design for the chat panel, the pane where you talk with Claude beside your files. If your panel looks different from that design, turn on the extension's **New Look** setting to get it. Your teammate most likely has that design already, provided she installed the extension for the first time in desktop VS Code.